To create a Managed Agents (beta) agent at the `max` level, or at `low`, `medium`, `high` or `xhigh`, a developer writes the level either as a string or wrapped in an object under `type`. Both shapes are accepted. The value belongs to the `effort` field of the `model` config object, the object that also carries the model's `id`.

```typescript
model: { id: "claude-opus-5-6", effort: { type: "max" } }
model: { id: "claude-opus-5-6", effort: "low" }
```